Tools could become pre-approved after an update to Claude Desktop v1.20186.0 (2026-07-09) if a third-party (3P) configuration already held an `allow` rule on a partial wildcard key like `"outlook_*"`. Such keys started working in that release, while exact keys and a lone `"*"` kept their earlier behavior. The cause was the new `*` wildcard matching for managed MCP `toolPolicy` keys.